A firsthand account from a company using Managed Agents on the Claude Platform was part of the program at Code w/ Claude 2026: attendees were told they would hear how Rakuten is using the product to power its work. That account was paired with instruction on the fundamentals of building a production-grade agent and deploying it. Both were billed under one session, titled "How to get to production faster with Claude Managed Agents".